If server-managed settings and organization policies from claude.ai are not reaching sessions in a Claude Code self-hosted environment, check where the runner (the program executing those sessions) sends model requests. That gap is the documented behavior of a runner pointed at Amazon Bedrock or Google Cloud's Agent Platform in place of the default Anthropic API. Changing the inference destination does not keep session content away from Anthropic, which receives it under either configuration. Self-hosted environments are a Team and Enterprise public beta.